Customers of a tool-rental chain ask how to use a tile saw, and the backend passes matching help articles to `claude-opus-5-6` as search_result blocks. The developer wants to print each quoted sentence with the article's address, but the case label `CitationSearchResultLocation` names a type incorrectly.

The Claude API C# SDK spells this citation type with a plural: `CitationsSearchResultLocation`. It is the kind of `TextCitation` that belongs to search_result blocks, and it offers `CitedText`, the quoted words, and `Source`.

```csharp
foreach (var citation in text.Citations ?? [])
{
    switch (citation.Value)
    {
        case CitationsSearchResultLocation s:
            Console.WriteLine($"{s.CitedText} ({s.Source})");
            break;
    }
}
```

In this loop, `text` is a `TextBlock` from the response, and `?? []` covers blocks whose `Citations` is null. The matching accessor keeps the plural as well: `TryPickCitationsSearchResultLocation`.